How can an application find out, without polling, that an OAuth credential in its Claude Managed Agents vault is past refreshing? For credentials of type `mcp_oauth`, a beta webhook reports exactly that, whether the cause is an irrecoverable error from the OAuth server or a refresh token that is invalid. Add `vault_credential.refresh_failed` to the event types that the webhook endpoint receives.